**Q: I'm modeling Claude Managed Agents resources in our backend and was going to use one generic lifecycle for everything. Reasonable?**

A single lifecycle would hide real differences, because each resource works in its own way.

Agents go through create, update, list-versions and archive. The list-versions operation means your model should allow for more than one version of an agent.

Sessions move through status transitions. They have semantics for idle and for terminated, plus rules about resuming, so store the actual status.

Environments carry cloud and networking configuration, have their own management endpoints, and follow a reuse model.

Give each of the three its own representation, and check the resume rules and the reuse model before deciding when to create new resources.